A cleanup script that strips mid-turn advisor models from many Claude Managed Agents (beta) agents cannot send one payload to all of them. On agents of the older `coordinator` type, switching types swaps out the whole `multiagent` block: the `agents` list disappears, while `subagents` and `workflows` come up at their default setting of on. The script should therefore look at each agent's type first and reserve this payload for those already on `multiagent_20261001`:

```json
{"multiagent": {"type": "multiagent_20261001", "advisor": {"type": "disabled"}}}
```